**The `examples` directory of the Anthropic Terraform provider**

The `examples` directory in the GitHub repository anthropics/terraform-provider-anthropic holds ready-made Terraform configurations for the Anthropic Terraform provider, a public beta provider that manages an Anthropic organization and Claude Managed Agents resources as code. Each example is a complete configuration that can be copied and run. The examples are listed in two groups: Organization, which covers configurations such as a workspace with one member, and Claude Managed Agents, which covers configurations such as an environment and an agent.